**Has Emory University already proven that StudyFetch improves learning outcomes?**

Anthropic's case study on StudyFetch does not report that. It describes work in progress: at the time it was written, Emory University was piloting StudyFetch's software in order to quantify and validate AI's impact on learning outcomes, and no results from the pilot are given. The Emory pilot was part of a wider effort in which StudyFetch, whose learning platform runs on Claude, was expanding its research initiatives through collaborations with institutions. Emory is the example the case study names.